404 Not Found from the Compliance API's remote session messages endpoint, `GET /v1/compliance/apps/sessions/remote/{session_id}/messages`, covers several situations for Claude Enterprise organizations. The session may be in `pending` status. It may not exist, or it may have been deleted. It may also belong to an organization that the Compliance Access Key used for the request cannot read.